Every month an office manager at a small consultancy works through documents stored on her computer. She does not write code, and she has heard that AI "agents" can carry out multi-step jobs, but she assumes they are meant for engineers.

Claude Cowork is aimed at people in her position. Anthropic describes Cowork as a way to give Claude access to your local files and let it complete tasks autonomously, and it frames the product as agentic capabilities for non-technical knowledge work. In Anthropic's Zapier customer Q&A, two of the three interviewed Cowork users work in marketing: Joe Stych, Head of Product Marketing, delegates first-draft homepage concepting to it, and Matt Brown, Senior Manager of Influencer Marketing, delegates inbox triage. The office manager would follow the same pattern, giving Claude access to the files and handing over the task.